On his first day reviewing pull requests for the official Anthropic SDK for C#, Mateo compares a diff with its description. The description mentions one new option, but the diff adds two. One change also breaks a rule in the repository's `CLAUDE.md` file. He wonders whether either is worth raising.

REVIEW.md, the code-review instructions in anthropics/anthropic-sdk-csharp, says both are. Each is on the list of issues to report as Important, as well as functional bugs:

- A violation of the repository's `CLAUDE.md`. The reviewer has to quote the rule.
- A new public name, parameter or option that the pull request description does not list.

Mateo therefore writes two findings. The first copies the wording of the broken rule from `CLAUDE.md`. The second names the public option that the description left out.